Every developer on Hannah's team has wired the desktop app to the issue tracker in a slightly different way, and as engineering manager she keeps fielding support questions. She wants one company-provided set of integrations.

Claude Desktop on 3P (third-party deployments) governs MCP (Model Context Protocol) servers with five managed-configuration keys in the Connectors category:

- `managedMcpServers` ("Managed MCP servers")
- `isLocalDevMcpEnabled` ("Allow local MCP servers")
- `allowedPluginMcpServers` ("Allowed plugin MCP servers")
- `deniedPluginMcpServers` ("Blocked plugin MCP servers")
- `strictPluginOnlyCustomization` ("Block MCP servers from users' and repositories' Claude Code files")

Hannah starts with `managedMcpServers` for the shared set and reviews the other four for local, plugin and Claude Code file servers. All five also work with the Admin Console, and unless a key's entry is labelled otherwise, with an MDM (mobile device management) profile, the local configuration file or a bootstrap server.